**Our Cowork telemetry shows that Auto mode blocked a few tool calls last week, and my manager asked me why. Is the reason recorded anywhere?**

It can be. On the `tool_decision` event in Cowork's OpenTelemetry export (Team and Enterprise plans), `classifier_category` holds the built-in rule that the Auto mode classifier names when it blocks a call, such as `"data_exfiltration"`. Auto mode appears in Cowork as **Automatically approve**.

Two conditions apply. The attribute is sent when your content capture settings, which choose the content that events carry beyond metadata, include the `toolDetails` category. It's also tied to the app version: Claude Desktop 3.1623.0 and later send it. If your blocked calls show no category, check both.